**How to divide a Claude Console organization into workspaces**

A Claude Console organization, the kind used for building with the Claude API, can be split into workspaces so that teams or environments stay apart. These steps use a staging and production split as the example.

1. **Start from the default.** Every Console organization comes with a default workspace. Further workspaces are ones you add.
2. **Add one workspace per boundary.** Create one for staging and one for production. A split by team is equally valid.
3. **Set limits and membership.** A workspace that you add can carry its own member list, its own spend limit, and its own rate limits, so staging can be given different numbers from production.
4. **Assign roles at both levels.** A member has exactly one organization role, such as admin or developer. Separately, that person has a role in every workspace they can use.
5. **Decide the reach of each key.** Developer API keys are the keys that call Claude, and such a key works in a single workspace or in several. Console Admin API keys serve a different job: they manage the entire organization, and creating one is restricted to admins.

Plan around where data ends up. Any given request to Claude runs in exactly one workspace, and the files and batches it creates remain in that workspace. A batch created by a staging request therefore stays in staging, even when the key that sent it can also call Claude in production.